**Q: With srt reads, allow beats deny. I assume writes follow the same rule, so `"allowWrite": ["."]` would override a `denyWrite` on `.env`?**

No, writes run the other way in Anthropic Sandbox Runtime (srt). `filesystem.allowWrite` is the array of paths a process may write to, and an empty array means no write access. `filesystem.denyWrite` carves exceptions out of those allowed paths and takes precedence over `allowWrite`. That is the opposite of reads, where `allowRead` wins over `denyRead`. In the configuration below, the current directory is writable but `.env` is not:

```json
{
  "filesystem": {
    "allowWrite": ["."],
    "denyWrite": [".env"]
  }
}
```